**Can my agent search its saved notes by keyword, or does Managed Agents memory need some kind of query API?**

It can run `grep` over them. In Claude Managed Agents, a memory store (public beta) is a workspace-scoped collection of small text documents that persists across sessions. Once a store is attached to a session, it appears inside the session container as a directory at `/mnt/memory/<store-name>/`, and each memory is an ordinary file there.

There are no dedicated memory tools. The agent uses the standard file tools for everything: `glob` to find files, `grep` to search them, `read` to open them, `write` and `edit` to change them, and `bash` for shell work. Whether changes are allowed depends on the `access` setting that the store was attached with.